An online furniture retailer mirrors its staff directory into its Claude Console organization through the Admin API. The sync script is blunt: it sends a removal or a role change for anyone whose record differs. For admins those requests always failed, so the developer never bothered to filter them out.

That accidental safety net is no longer dependable. As of January 7, 2027, the Admin API can manage admins in most Claude Console organizations. Requests to remove an admin or to change an admin's role, which used to fail, can now succeed. Before the next run, the developer should inspect what the script sends for each admin. If the directory lists an admin under a different role, or doesn't list that person at all, the script's request could now really demote or remove them, so those records or the script's logic need correcting.